Three outcomes are possible for what an OpenAI SDK client places in a user turn bound for Claude through Anthropic's OpenAI SDK compatibility layer. Plain strings, `text` parts, and the `url` of an `image_url` part get full support. The image's `detail` setting and the message `name` are disregarded. Audio and files fail with a 400 error when sent as `input_audio` or `file` parts. These rules apply where `messages[n].role == "user"`.